Old or absent data gets disclosed to the buyer during a sourcing event instead of being passed over. Outdated usage figures, or an export that never refreshed, are reported with their time window and as-of date so that they are not mistaken for present demand. A lack of purchase-order history means today's price is unknown, and the buyer is told there is nothing to compare bids against. These disclosures are required by `supplier-quote-request`, the RFQ skill in the Claude for Manufacturing plugin.